A data team keeps some agent sandboxes running for a long time, and its administrator is considering a lifetime limit on the tokens those sandboxes use to talk to the gateway.

The openshell-policy project in Anthropic's claude-quickstarts repository has a warning for her. On NVIDIA OpenShell 0.0.116, with `gateway_jwt.ttl_secs` set, a sandbox older than the TTL lost its supervisor-to-gateway channel with `ExpiredSignature`, because nothing renewed the token. Log and denial flushes stopped, policy refresh stopped, and `sandbox exec` failed. The project's ISSUES.md lists this as not yet re-checked on 0.1.2, so its status there is open. The project leaves `ttl_secs` unset and notes that long-lived sandboxes, the kind her team runs, are the ones that would hit the problem.